`defaultHeaders`, an option of the `Anthropic` constructor in the Claude API TypeScript SDK, is where the `anthropic-workspace-id` header is set. The header is used when the API key is not scoped to one workspace, and its value names the workspace. The id in the example below has the form `wrkspc_...`.

```typescript
import Anthropic from "@anthropic-ai/sdk";

const client = new Anthropic({
  defaultHeaders: { "anthropic-workspace-id": "wrkspc_..." },
});
```